An admin reading skill and connector analytics through the Claude Enterprise Analytics API may see a placeholder where a custom skill or custom plugin name belongs, and no names for custom connectors. Chat usage is missing too, including chat in the unified Claude experience (chat and Cowork combined). The claude.ai analytics dashboard shows the same gaps. On Claude Enterprise, these changes follow from CMEK, the customer-managed encryption key feature.